During a code review, Priya spots a patch from a teammate that rebuilds every loaded transcript entry so that its `"type"` field comes first. The teammate had seen Postgres shuffle the fields and feared that the SDK would stop recognizing entries.

The patch duplicates work that the Claude Agent SDK for Python already does. The reordering is real: the reference adapter `PostgresSessionStore` keeps entries as `jsonb`, which returns object keys shortest first and then by byte order. However, the SDK's `*_from_store` read helpers hoist `"type"` to the first key when they re-serialize entries. That step keeps the SDK's lite-parse tag scan working no matter how the store arranged the keys. Priya can drop the patch and let the adapter's `load()` return entries as Postgres gives them, since the `SessionStore` contract asks only for deep-equal results.